**Q: I broke the `deny` list in our Claude Code managed settings, and now our `allow` rules stopped working too, even though they're fine. Bug?**

It's intended behavior in Claude Code v2.1.282 or later. As long as a `deny` or `ask` list in `permissions` can't be read at all, Claude Code withholds `allow` and `additionalDirectories`, so that grants never take effect without the restrictions you wrote next to them. The report names every withheld grant and the list it couldn't read.

The `autoMode` block has a similar safeguard with a wider trigger. There, a `soft_deny` or `hard_deny` list that can't be read, or that merely lost an invalid entry, causes `allow` and `environment` to be withheld.